**I build every Claude Platform OAuth URL from the base `https://auth.claude.com/v1/oauth/`, so my approval link ends in `/v1/oauth/authorize`. Correct?**

That base fits three of the four `auth.claude.com` endpoints, but the approval page is the exception. Its path has no `/v1`:

```text
Browser visit (approval page):
https://auth.claude.com/oauth/authorize

POST with client authentication:
https://auth.claude.com/v1/oauth/par
https://auth.claude.com/v1/oauth/token
https://auth.claude.com/v1/oauth/revoke
```

PAR stands for pushed authorization request. Your app sends `POST` requests to the PAR, token and revocation endpoints with its client authentication parameters in the body. The authorization endpoint is where you send the person's browser so that they can approve. Claude Platform OAuth is in beta, so these endpoints can change.